**`testAPICall(name, fn)`**

`testAPICall(name, fn)` is a JavaScript helper for Zoom API tests in the testing guide of the Zoom plugin, a partner-built Claude plugin in Anthropic's knowledge-work-plugins repository. It logs a "Testing" line with the test name and awaits `fn`. On success it logs "Pass" and returns the result. On failure it logs "Fail" with `error.message` and rethrows the error.

```javascript
async function testAPICall(name, fn) {
  console.log(`Testing: ${name}`);
  try {
    const result = await fn();
    console.log(`Pass: ${name}`);
    return result;
  } catch (error) {
    console.error(`Fail: ${name}:`, error.message);
    throw error;
  }
}
```